The security center is a new page in Organization settings for Claude Enterprise, which Anthropic made available in beta on November 5, 2026. It was announced in the Claude changelog under the product Claude and the account type Enterprise. The page collects an organization's Claude security settings and compares them with the configuration that Anthropic recommends.